`client.endpoints` is where the endpoint wrappers of Zoom's `@zoom/rivet` JavaScript package are reached. A call names a group, then an operation, and passes one object with the keys `path`, `query` and `body`:

```text
client.endpoints.<group>.<operation>({ path, query, body })
```

Here `<group>` and `<operation>` are placeholders for real names. The partner-built Zoom plugin for Claude records this pattern in its Rivet Reference Map as one of the key API shapes.